**Paying half price for Claude requests that can wait**

An app can cut the cost of each Claude request in half if it accepts two conditions. It must be able to wait as long as 24 hours for the replies, and it must cope with replies that don't follow the order of the requests. The app gets this 50% lower price by submitting many requests to the API together, as one Message Batch. Amazon Bedrock, Microsoft Foundry and Claude Models on Google Cloud (Google managed) don't offer the Message Batches API.